**How on-demand compaction is billed and counted**

On-demand compaction is a beta feature of the Claude Messages API, enabled with the `compact-2026-09-04` beta header. An application sends its conversation with `"compaction": {"type": "summarize"}`, and Claude returns one signed `compaction` block holding a summary in place of a reply. The block then replaces the messages it summarizes.

Writing that summary is a model call, and the platform treats it like any other request: it is billed and it is rate-limited. The cost is paid when the block is produced. Later requests that send the block back add no compaction cost.

The accounting sits in `usage.iterations`, where the summarization call appears as the `compaction` entry. The top-level `input_tokens` and `output_tokens` of a compaction response are both zero, because those fields have no generated reply to describe. A usage tracker that reads only the top-level fields therefore records nothing for a call that was billed. The correct total for a conversation comes from summing across `usage.iterations`.

Prompt caching works with the block. Setting `cache_control` on the `compaction` block places a cache breakpoint after the summary.

The token counting endpoint does not help predict the summarization itself, since it ignores the `compaction` parameter. One case breaks that rule. With async tools, a `tool_result` block can have `status: "running"`, and a token counting request that sets `compaction` while `messages` contains such a block gets a 400 error.